The webmaster of a hobby astronomy club, Yusuf, has been asked by the committee to keep the club's site out of Claude's web search. The site mixes articles, observing logs, photos and video clips, and he wants to know whether one approach can cover such varied material.

Disallowing Anthropic's bots is one of the ways a site owner can block or remove a website from Claude web search, and it applies to all content types, so it suits a mixed site like this one. Anthropic publishes separate instructions for doing it, linked from the Claude Help Center, and Yusuf should follow those. It differs in scope from blocking media files against search partners' crawlers with robots.txt rules, which applies to images and video. Removing content, password protection and the noindex robots meta tag are other options that cover all content types.